`between_tools` is a thinking setting for Claude Sonnet 5.5 on the Claude API. It turns upfront thinking off, so the model's reasoning happens only between tool calls, and total response time is the same or faster. The setting matters for anyone who runs with thinking off, because Sonnet 5.5 returns an error for requests that set thinking to `disabled`. Make the change to `between_tools` before you switch to the model.